One step of setting up NVIDIA OpenShell as a self-hosted sandbox for Claude Managed Agents has to be done by a person: supplying the key that the host's poller uses to reach the self-hosted environment. The `openshell-sandbox` setup skill in anthropics/claude-quickstarts tells Claude to hand this step over. The person opens the Console, goes to Environments, selects `quickstart-self-hosted-sandbox-openshell-env`, opens Keys and mints a key. After running `cp .env.example .env`, they remove the comment marker from one line of `.env` and paste the key there. That line is `ANTHROPIC_ENVIRONMENT_KEY=`.